**Stopping feature-flag fetching, and what it costs**

Remote Control in Claude Code depends on feature-flag fetching, as do some other features, so all of them become unavailable once fetching is switched off. Telemetry event logging is a separate matter and keeps running until `DISABLE_TELEMETRY` is set as well. On Claude Code v2.1.319 or later, the environment variable that stops feature-flag fetching is `CLAUDE_CODE_DISABLE_FEATURE_FLAGS` with the value `1`.

```json
{
  "env": {
    "CLAUDE_CODE_DISABLE_FEATURE_FLAGS": "1"
  }
}
```